Realm roles decide which agents get which MCP server scopes in a Keycloak realm for self-hosted Claude Managed Agents. Each scope has one role of its own, and the role is assigned in two places: on the **Scope** tab of the matching client scope, and on the **Role mapping** tab of only those users whose agents have the scope. Without a role, a client scope goes to every agent. The `default-roles-` role that Keycloak puts on a user may remain.